**Is the Anthropic Terraform provider's schema stable?**

*I assumed that an official provider wouldn't alter its resources after release. Can I skip worrying about upgrades?*

That assumption doesn't hold yet. The Anthropic Terraform provider, which manages Claude Platform resources as code, is in beta. While the beta lasts, both its resource types and the arguments that those types accept can change.

The way to stay in control is to commit your Terraform lock file alongside your configuration. With the lock file committed, your team chooses when to adopt the provider's changes. That matters for any configuration built on resource types such as `anthropic_beta_agent` or `anthropic_beta_environment`, since their arguments are among the things that may change during the beta.